**Q: Claude Code says it's ignoring entries from my project settings because "this workspace has not been trusted." Are all my permission rules switched off, including the ones that block things?**

Only some of them are. The warning means Claude Code found `permissions.allow` rules or `permissions.additionalDirectories` entries in the project's `.claude/settings.json` or `.claude/settings.local.json` and left them unapplied. Allow rules from project settings require workspace trust, which you grant by accepting the trust dialog. Your `deny` and `ask` rules aren't affected by this.

The message begins like this:

```text
Ignoring 2 permissions.allow entries from .claude/settings.local.json: this workspace has not been trusted.
```

The count, the setting name and the file name change with your configuration.